**`ANTHROPIC_WORKSPACE_ID` for MCP tunnel setup**

`ANTHROPIC_WORKSPACE_ID` selects the workspace used by the setup component for MCP tunnels on Claude Platform (research preview, programmatic access). Set it when the Workload Identity Federation rule is scoped to a workspace other than the organization's default. Without it, the setup component uses the default workspace.

```bash
export ANTHROPIC_WORKSPACE_ID=wrkspc_...
```

If the setup component creates the tunnel automatically, the new tunnel is placed in that workspace.